**Converting a dollar figure into a session cap**

Multiply by 100 before entering a spend limit for a Claude Managed Agents (beta) session, because budgets are expressed in US cents. Fifty cents is written `"50"`, $1.25 is written `"125"`, and $5 is written `"500"`. The resulting string goes in the `amount` field of the budget's `max_list_cost` object, alongside the currency:

```json
"max_list_cost": {"amount": "125", "currency": "USD"}
```